# Worked example: moving Claude-made widgets to a new iPhone

Dana is on the Max plan and uses two custom widgets that Claude built for her in chats, a beta feature of Claude for iOS that is also on Pro and Ultra. One is a water tracker with a 40-day streak. The other uses her location. She replaces her phone with another iPhone running iOS 26.4 or later and the latest Claude app.

**Do the widgets return?** Yes. After a move to a new device, widgets come back when the Claude app is opened. The same holds after a reinstall or a fresh sign-in.

**Does the streak return?** No, what she entered is gone. Counts, streaks, and lists are saved only on the device where they were entered. They don't sync elsewhere, and restoring a backup won't help because backups leave them out.

**Could she have lost the streak without changing phones?** She could have. Deleting the Claude app, deleting the widget or its artifact, or signing out would each have erased it. So would the end of her session, for instance through expiry or Log out of all devices.

**What setup remains?** Dana may need to add both widgets to the Home Screen again and tap "Allow" again for the one that needs access.

**What keeps the location widget working?** She should open the Claude app at least once a week. The widget stops reading her location after seven days without the app, and at about that point it can stop getting new content and say "Update in Claude." The weekly habit also applies to widgets that use Claude or a connected app, or that get content from a chat or a scheduled task. Such a task may keep running until it is deleted.